**Why a Claude for M365 collector might receive no conversation content**

A custom OpenTelemetry collector can be configured for Claude for M365 and still see no conversation or tool content. This happens when the settings that name it select no kinds of content, since the add-in delivers only what was selected. The selective behavior belongs to collectors named in an administrator-managed settings document, of which the document delivered by the Enterprise Admin Console is one example.